# Design note: the ingestion path of ContextualVectorDB

`ContextualVectorDB`, the Python class in the Claude Cookbook's contextual retrieval guide (September 13, 2024), divides ingestion between two services. Claude, called through the Anthropic SDK, writes a short context for each chunk. Voyage AI then turns the context plus chunk into a vector.

**Order of work.** Each Claude request contains the whole document, marked with `"cache_control": {"type": "ephemeral"}`, followed by one chunk. Prompt caching lets the document be written to the cache a single time and read back for every chunk in it, so the benefit grows with the number of chunks per document. For that reason, work is submitted document by document:

```python
for doc in dataset:
    for chunk in doc["chunks"]:
        futures.append(executor.submit(process_chunk, doc, chunk))
```

Sequential processing is crucial for cache efficiency, so chunks should not be randomly shuffled.

**Accounting.** Worker threads update shared counters under a lock:

```python
with self.token_lock:
    self.token_counts["input"] += usage.input_tokens
    self.token_counts["cache_read"] += usage.cache_read_input_tokens
    self.token_counts["cache_creation"] += usage.cache_creation_input_tokens
```

At the end, the class divides cache-read tokens by the sum of all three counters and multiplies by 100, falling back to 0 when the sum is zero. The result is the percentage of input tokens read from cache.

**Embedding.** After all contexts are generated, the texts go to Voyage AI in slices of 128 through `self.voyage_client.embed(texts[i : i + batch_size], model="voyage-2").embeddings`. The nested batch results are then flattened into one list of embeddings, stored next to the metadata.